**Q: I need to get some extra provider-level data through to whichever LLM vendor the MCP client uses for sampling. Is there a pass-through field, and does MCP define a schema for it?**

There is a field, but MCP sets no common format for its contents. The params of the Model Context Protocol's `sampling/createMessage` request, which a server sends to have the client sample an LLM, include an optional `metadata` parameter of type `JSONObject`. It carries metadata to pass through to the LLM provider, and the format is provider-specific.

Because the client has full discretion over model selection, your server doesn't control which model ends up handling the request, which matters when the format depends on the provider. Sampling is deprecated as of protocol version 2026-07-28 (SEP-2577) and remains in the specification for at least twelve months.